A trade-show exhibitor's sales rep logged in to Claude on three rented demo tablets and flew home without logging out. The company's workaround so far has been to remove the person from the organization and invite them back, which is heavier than the problem deserves.

The Admin API has a lighter option. On November 5, 2026, it gained a beta capability to sign a member of a Claude Enterprise (claude.ai) organization out of Claude everywhere. The member stayed in the organization and could sign in again, so the rep keeps the membership and simply logs in afresh.

The request needs a beta header, and there are some things that it doesn't end; the "Sign a member out everywhere" guide covers both. Because the member can sign straight back in, the request is not a way to take away someone's access.